**I'm setting up GitHub for Claude Tag on the Git providers page. A colleague said to click "Connect," but I only see "Add organization." Am I in the wrong place?**

You're in the right place. On **Organization settings > Git providers**, the button beside the **GitHub** heading reads **Connect** at first and changes to **Add organization** once a GitHub account is connected. After you click it and complete the GitHub authorization, the table in the **GitHub** section lists the GitHub accounts that the Claude GitHub App is installed on. The **Type** column reads **Organization** or **Personal**. The **Status** column shows **Connected** for an account already linked to your Claude organization and **Not linked** for one that still needs linking.